**Tuning recheck settings in redocly.yaml with Claude**

A project's `redocly.yaml` can hold a `recheck` block and `recheck/*` presets, and these have to be created and later tuned. The work involves picking which presets to use, basing severities on measured counts, adding exceptions, adopting a baseline and validating. In the Redocly plugin on the Claude marketplace, the skill meant for these tasks is `recheck-config`.